Hiro runs document control at a machining plant. An engineer wants a design comparison written up with Claude, and Hiro asks what format it will arrive in, because he cannot find the plant's form for such studies.

The trade-study-report skill in Claude for Manufacturing has the decision memo follow the plant's trade study template, which it treats as a controlled document per the plugin's `shared/artifact-style.md`. When no template is on file, the memo uses a plain neutral format and names the missing template. The house artifact style is permitted only for a separate internal comparison view, and the memo itself never uses it. In Hiro's case the memo arrives in the plain neutral format, with the absent template named. If the plant has its template on file, the memo follows that instead.